A regional sales director at a furniture company spends every Monday waiting for an analyst to write SQL, export the results, and paste charts into slides. She knows what she wants to ask, but she doesn't write queries herself.

Claude Data fits this job. It turns questions about a company's data into dashboards, data stories, narrated short videos, and letters. She connects the company's data warehouse or another app, asks her question in plain language, and Claude writes the queries and builds the result. She could type "Build a dashboard of this quarter's revenue by region" and get charts without writing any SQL. Claude Data is available on Pro, Max, Ultra, Team, and Enterprise plans.